**Overriding the model for all workflow agents together**

A Claude Code dynamic workflow (CLI v2.1.154 or later) can spawn dozens to hundreds of subagents from one orchestration script, and a user may want to change the model for the whole set in a single step. Prompt instructions are the way to steer which stage gets which model, and the session's model is the default. For a blanket override that covers each agent in the run, the user sets an environment variable named `CLAUDE_CODE_SUBAGENT_MODEL`.